SessionStart, Setup, CwdChanged, and FileChanged hooks in Claude Code share an ability: they can dynamically supply environment setup for the Bash commands Claude Code runs. They do so by populating `CLAUDE_ENV_FILE`, the variable that points to a shell script. Claude Code executes what that script contains in the same shell process as each Bash command, just before the command, so exported variables reach it.